Sticky notes on the fume hood haven't kept Daniel on track with his course. He wants a nudge that arrives every weekday without his having to rewrite it.

Claude can set this up as a scheduled task. The AI Fluency for Scientists course (beta, on Claude Academy) has him open claude.ai, start a new chat and paste this prompt, filling in the time:

```
Set up a scheduled task that runs every weekday at [a time of day] for the next eight weeks.

Each time, remind me to do the next module of my course, AI Fluency for Scientists. Give me one short line of encouragement and this link: academy.claude.com/courses/ai-fluency-for-scientists

Send it by email if you can. If you can't, tell me where I will see it.
```

The last lines ask for email and cover the case where Claude can't send it, by asking where the reminder will appear.